**Q: Zoom Video SDK, custom waiting room, transfer message gets lost. Fix?**

Keep the transfer state on your backend, and allow the customer to fetch the transfer details after join. That is the fix recommended by the Video SDK web troubleshooting guide in the partner-built Zoom plugin (anthropics/knowledge-work-plugins) for a "missed" command channel transfer message, the case where Admit is clicked but the customer never moves to the main session. The guide's reasoning is that the command channel does not replay history, so a customer who was not fully in the waiting session at send time never sees the message. With the state stored on the backend, the customer has a second way to learn about the transfer.